Amara builds internal tools for a university library. Three things keep happening in her Claude Code work: finished code is more tangled than it has to be, nobody has launched the app to see whether a change behaves, and questions about the codebase fill the main conversation with detail.

These match the three example subagents in Anthropic's AI-native SDLC playbook of August 21, 2026. A subagent is a scoped helper inside one session, with its own context window and tool limits, suited to jobs that recur across tasks.

The first example is a code simplifier, which strips needless complexity after the main agent finishes. The second is a verifier, which runs the app and checks behavior. The third is a researcher, which explores the codebase and reports back without flooding the main context. Amara would define each one as a markdown file in `.claude/agents/`.